External Storage is the Claude Admin API's name for registered buckets, including the buckets that a platform's customers hold under Enterprise Frontier Safeguards (EFS) with a customer-held bucket and key. A platform lists a customer's registered buckets with this call, authenticated with an Admin API credential:

```
GET /v1/organizations/external_storage
```

The path uses the term `external_storage` rather than the word "bucket". The list can be filtered by customer with `user_profile_ids[]`, which takes up to 10 user profile IDs.